**I'm following the MCP tunnel leak response for Claude Enterprise. One of our installs is deployed with Argo CD under a custom name, and another uses Docker Compose. How do I adapt the commands?**

These defaults hold unless a step says otherwise:

* **Helm:** commands use `values.yaml` and the name `mcp-tunnel`.
* **Docker Compose:** commands run in that install's deployment directory.
* **A different install name:** use it in place of `mcp-tunnel` in each of that install's steps and commands, including in the related procedures that the response points you to.
* **Argo CD or `kubectl apply`, Kustomize included:** follow the Helm instructions wherever your tool has none of its own.

For the Argo CD install, fall back to the Helm steps and substitute your custom name. For the Compose install, change into its deployment directory before running commands.